An engineering lead, Farah, is reviewing a pull request for a Claude Code plugin. Some server entries declare what kind of connection they are and one does not, and she wants to know if that is a mistake.

The plugin-dev mcp-integration skill describes four types of Model Context Protocol (MCP) server. The stdio type is a local process. SSE (Server-Sent Events) uses `"type": "sse"`, HTTP for REST APIs uses `"type": "http"`, and WebSocket for real-time communication uses `"type": "ws"`.

In the skill's examples, those last three combine `type` with a `url`:

```json
{
  "hosted-service": {
    "type": "sse",
    "url": "https://mcp.example.com/sse"
  }
}
```

The stdio examples look different: they use `command`, `args` and `env` and carry no `type` field. If the entry that caught Farah's eye has a `command`, it matches the skill's stdio shape.